Compliance API coverage for Claude Cowork and Claude Code became generally available, according to an update from Anthropic dated August 26, 2026. The general availability applied to Cowork on desktop, web, and mobile, and to Claude Code in the CLI and on desktop. This coverage had first been announced on August 11, 2026, as a beta for Claude Enterprise customers.